**Which Code with Claude London recording should you watch?**

Code with Claude London was an Anthropic event held in London on May 19, 2026. Its talks were recorded, and 24 recordings were offered afterward, sorted by track. This guide matches nine of them to a viewer's interest, going by their titles.

*For Claude Code,* two Anthropic sessions name it in the title: "What's new in Claude Code" (Ralph Ramos) and "Beyond the basics with Claude Code" (Daisy Hollman).

*For agents,* Ravi Trivedi of Anthropic spoke on "Memory and dreaming for self-learning agents." His colleagues Michael Cohen and Harrison Stall shared the session "How to get to production faster with Claude Managed Agents."

*For model choice,* Lucas Smedley of Anthropic gave the talk "Picking the right model."

*For design,* Dan Cary of Anthropic presented "Designing with Claude: From prompt to production."

*For a customer's account of scaling,* there are talks from Base44 and Spotify. Gabriel Grinberg and Yoav Orlev of Base44 delivered "From one person to 80: Scaling a hypergrowth engineering org with Claude Code," which also suits viewers interested in Claude Code. Spotify's Niklas Gustavsson delivered "Coding is no longer the constraint: Scaling devex to teams and agents at Spotify." The word "devex" in that title abbreviates developer experience.

*For the start of the event,* the opening keynote was recorded too. Its speakers were Angela Jiang, Boris Cherny, Cat Wu, Katelyn Lesse and Lisa Crofoot, all of Anthropic.